# Decision Guide: Pre-Fetched or Webhook-Only Meeting Records

The "Complete Integration Example" in the use case "Meeting Details with Event Subscription" belongs to the Zoom plugin, found at partner-built/zoom-plugin in the anthropics/knowledge-work-plugins repository. It is a Node.js Meeting Dashboard Integration built on Express, axios and crypto, combining the zoom-rest-api skill for meeting details with the webhooks skill for real-time updates. A meeting record can originate from either skill, and the field `tracking_status` shows which one created it.

## Pre-fetch when the full details are wanted

Calling `GET /api/meetings/:meetingId` makes the server request `GET https://api.zoom.us/v2/meetings/{meetingId}` with `Authorization: Bearer <token>`. The server stores the returned details, adds empty `participants` and `events` arrays, and marks the record `tracking_status: 'active'` so that later webhook events update it. The caller receives `id`, `topic`, `start_time`, `join_url` and `host_email`. This path can fail, in which case the response uses the upstream error's HTTP status, or 500 if the error has none.

## Rely on webhooks when the ID and topic are enough

The webhook handler identifies a meeting with `String(payload.object.id)`. When that meeting was not pre-fetched through the REST API, the handler builds a minimal record:

```javascript
meeting = {
  id: meetingId,
  topic: payload.object.topic,
  participants: [],
  events: [],
  tracking_status: 'webhook_only'
};
```

## Summary

| Question | `'active'` | `'webhook_only'` |
|---|---|---|
| Created by | `GET /api/meetings/:meetingId` | `POST /webhooks/zoom` |
| Initial meeting data | fetched Zoom details | `id` and `topic` |
| Updated by webhook events | yes | yes |

The use case lists "Fetch meeting details first" among its best practices, in order to get context before events arrive.